"Claude Code Best Practices: Power User Insights from Lightspeed Portfolio Companies," an on-demand webinar from Anthropic, features power users of Claude Code, who share three kinds of material. The first is advanced techniques. The second is quantified insights on ROI (return on investment). The third is practical guidance on evolving from traditional coding to what Anthropic calls "AI-powered development supervision."